**Using a gcloud access token to count Claude tokens**

An access token printed by the `gcloud` command-line tool is the credential for counting Claude tokens on Google Cloud (Anthropic managed). The command `gcloud auth application-default print-access-token` produces it, and the request presents it as a bearer token. When calling the beta count_tokens endpoint on `claude.googleapis.com` from curl, this comes down to one `Authorization` header:

```bash
-H "Authorization: Bearer $(gcloud auth application-default print-access-token)"
```

For comparison, the same method uses an `api-key` header on Microsoft Foundry and AWS SigV4 signing on Amazon Bedrock and Claude Platform on AWS.